# Two roles, one MCP tunnel: how the work is divided in Claude Enterprise

An MCP tunnel lets a Claude Enterprise organization add its own MCP servers as connectors in claude.ai. When the tunnel is deployed with Docker Compose, two people share the job. The engineer works on a Linux host, runs commands in bash or zsh, and deploys the tunnel stack. An Owner, meaning someone with the Owner or Primary Owner role, handles the steps in claude.ai. Teams that run Kubernetes use Helm rather than Docker Compose.

Before either person starts, the organization has to qualify. It must be on the Enterprise plan, have an Owner, and be located in a supported region. Access to MCP tunnels is requested from the Anthropic account team. API key creation must also be turned on, since the Owner can't create the tunnel's tokens while it is off.

The MCP servers have entry conditions of their own. Each one must use the Streamable HTTP transport, require OAuth, and stay within the limits for MCP servers.

Once access is in place, the Owner opens **Organization settings > Tunnels**, clicks **Create tunnel**, and enters a name. That name is permanent. The Owner then copies two identifiers: the **Tunnel ID**, which begins with `tnl_`, and the **Domain**, in the form `abc123.tunnel.anthropic.com`.

The handover treats identifiers and tokens differently. The Owner simply gives the ID and domain to the engineer. The tokens, which are a connect token and, unless the engineer uses their own certificates, a setup token, travel through the organization's secrets manager. After the stack is deployed, the MCP servers are added as connectors.